The ai-governance-legal cold-start interview, the setup conversation for this plugin in Anthropic's claude-for-legal repository, tells non-lawyer users that the plugin will pause before steps that have legal consequences. It gives three examples: approving an AI use case for deployment, signing a vendor AI agreement, and certifying an impact assessment. At such a pause, the script says, the plugin will ask whether the user has reviewed the matter with an attorney and will put together a short brief so the conversation with that attorney is fast.